**Method and path limits in a Claude Tag bundle**

Method and path limits in a Claude Tag bundle shouldn't be your only control for Claude Code sessions. A host can accept requests that the bundle doesn't allow if it honors overrides, such as an `X-HTTP-Method-Override` header or a `_method` parameter, or if it ignores letter case or `;` parameters. Limit each credential's permissions at the service itself. Allow only the paths that sessions need instead of blocking part of a prefix. For sessions through the self-hosted Agent Proxy (public beta), also strip override headers.